Olu runs community outreach for a transit agency and pulls mood ratings out of free-text model replies with regular expressions, which break whenever the wording shifts.

With tool use in the Claude API, the ratings can be the fields of a tool's `input_schema`, which describes the inputs Claude fills in when calling that tool. The Claude Cookbook "Tool choice" notebook (published May 15, 2024) does sentiment analysis this way on `claude-haiku-5-5`, using three required `"number"` properties:

```python
sentiment_tool = {
    "name": "print_sentiment_scores",
    "description": "Prints the sentiment scores of a given tweet or piece of text.",
    "input_schema": {
        "type": "object",
        "properties": {
            "positive_score": {
                "type": "number",
                "description": "The positive sentiment score, ranging from 0.0 to 1.0.",
            },
            "negative_score": {
                "type": "number",
                "description": "The negative sentiment score, ranging from 0.0 to 1.0.",
            },
            "neutral_score": {
                "type": "number",
                "description": "The neutral sentiment score, ranging from 0.0 to 1.0.",
            },
        },
        "required": ["positive_score", "negative_score", "neutral_score"],
    },
}
```

Olu reads the scores from the `input` of the `tool_use` block. Defining the tool doesn't guarantee a call: under `tool_choice={"type": "auto"}` with no good prompt, Claude Haiku 5.5 skipped it in the notebook's examples.